**Q: So once the GL Reconciler has traced a break, it posts the correcting entry to the ledger for us?**

It does not. Nothing in the GL Reconciler managed-agent template, from Anthropic's anthropics/financial-services repository, writes to a system of record. The agent finds breaks between the general ledger and subledger, traces their root cause and produces an exception report for controller sign-off. Its general ledger and subledger MCP connections are read-only, and the `resolver`, the tier that holds the write tools, has no connectors and writes the report to `./out/`. Ledger adjustments require human approval outside the agent.